# Do and don't: interactive `org:admin` sessions in the `ant` CLI

An interactive session signs you in with `ant auth login --profile admin --admin` so that you can call the Workload Identity Federation endpoints of the Claude Admin API as yourself. The token acts as a user and its `org:admin` scope covers the whole organization.

## Before signing in

**Do** run `ant profile list` and record the profile marked with an asterisk.

**Don't** assume that the sign-in affects only the current window. It makes `admin` the active profile for your other shells as well, and clients there that use the active profile, such as the `ant` CLI, can run as an admin until you switch back.

## When the sign-in is refused

**Do** read the message. If it says `This organization doesn't allow signing in without an API key`, rerun the commands with a different flag:

```bash
ant auth login --profile admin --scope "org:admin"
```

**Don't** use the resulting token for inference. It can manage the organization, but it can't call Claude.

## When requests return 401

**Do** refresh the short-lived token first:

```bash
export ANTHROPIC_AUTH_TOKEN=$(ant auth print-credentials \
  --profile admin --access-token)
```

**Don't** start with a new login. That is the second stage, for 401s that persist after the refresh. At that point, repeat the `ant auth login` command that you used originally, so a session opened with `--scope "org:admin"` is renewed with that same flag. Then run the `export` command once more.

## When the work is finished

**Do** reverse what the sign-in commands changed, and restore the profile that you recorded at the start.

**Don't** leave `admin` active after the task ends.